**Working through a backlog of repository warnings**

An application security engineer faces hundreds of alerts on her team's GitHub repositories. She talks through them with Claude, then switches to the website to close or hand off each one.

The built-in GitHub connector in Claude Desktop can take those actions. For third-party (3P) deployments, Claude Desktop v19.28495.1 (2026-12-15) let Claude dismiss, resolve, reopen, or assign security alerts where the connector's `toolsets` includes `all`, `code_security`, `dependabot`, or `secret_protection`. Any one of those four values meets the condition.

Claude asks first by default, so she sees a question before an alert changes. She has her administrator check that `toolsets` includes one of the values. Teams whose `toolsets` already includes `all` gained these actions with the update.